# Self-Test: Claims and Token Flow in SPIFFE Federation with the Claude API

These questions concern Workload Identity Federation for workloads identified by SPIFFE, the CNCF workload identity standard. A JWT-SVID is a SPIFFE identity issued as an ordinary signed JSON Web Token, and SPIRE is the standard's reference implementation.

## Questions

1. An issuer follows the JWT-SVID spec exactly. Which claims that Anthropic requires might still be missing?
2. In SPIRE, where do those claims come from?
3. Put these in order for `discovery` mode: present the token, fetch the token, prepare Anthropic's side.
4. A team uses a SPIFFE issuer other than SPIRE. Which part of the setup differs?

## Answers

1. `iss` and `iat` might be missing. The spec mandates neither, but Anthropic requires them in addition to `sub` and `aud`, so the issuer has to be configured to populate both.
2. The `jwt_issuer` server setting supplies `iss`. Its value must equal the `issuer_url` of the federation issuer registered with Anthropic, which in `discovery` mode is the discovery endpoint's public URL. SPIRE sets `iat` automatically.
3. Preparation comes first: register the discovery URL as a federation issuer and write a federation rule matching the workload's SPIFFE ID. After that, the workload gets a JWT-SVID on demand from the Workload API. Finally, it presents the JWT-SVID to Anthropic's token-exchange endpoint.
4. Only the SPIRE configuration is replaced. The team sets up the issuer's OIDC discovery endpoint and JWT-SVID retrieval by following that product's documentation. Provided `iss` and `iat` are present, the steps for configuring Anthropic, acquiring and using the token, and scoping the rule hold for any SPIFFE implementation.